Ravi's monitoring dashboard at a solar installer checks a stored attachment ID and suddenly reports "not found." The Bundle itself still exists, so he needs to know what the error means.

He is calling Get Bundle Target in the beta Claude Tag organization API. A Bundle is a set of grants for Claude sessions, and a Bundle Target is its attachment to a Slack channel or Slack workspace. The endpoint returns one Bundle Target:

```
GET /v1/organizations/claude_tag/bundles/{bundle_id}/targets/{target_id}
```

The API documents two situations that return 404. In the first, `target_id` is the identifier of a Bundle Target belonging to another Bundle, so the ID and `bundle_id` do not go together. In the second, the Bundle Target was detached. Ravi can check that his dashboard pairs the right IDs and call List Bundle Targets, `GET /v1/organizations/claude_tag/bundles/{bundle_id}/targets`, to see the current attachments.